**Black Duck Security Scanner: how the names fit together**

Black Duck Security Scanner is a plugin listed in the Claude marketplace. Its one-line description reads "AI-powered security vulnerability scanning via Black Duck Signal." Three similar names appear around this plugin, and each refers to a different thing.

*Black Duck Security Scanner* is the name of the marketplace entry, the item that carries the "Add to Claude" link.

*Black Duck Signal* is the origin of the analysis. The vulnerability scanning that the plugin offers is provided via Signal, and the listing describes Signal's security analysis as AI-powered.

*Black Duck MCP* is the connecting piece. MCP stands for Model Context Protocol, a standard through which an AI application reaches outside tools and data. According to the marketplace listing, Black Duck MCP brings Signal's analysis directly into Claude Desktop, which is the Claude application that the listing names.

MCP also shapes what comes back from a scan. The plugin exposes its results as MCP resources, meaning data made available to the application through the protocol. The listing gives the purpose of this format as "detailed AI-driven analysis."

The description therefore mentions AI at two points. Signal's security analysis is called AI-powered, and the results are then exposed as resources for AI-driven analysis. Working inside Claude Desktop does not keep the code local: the listing notes that scanned source content is transmitted to Black Duck's remote analysis endpoint for processing.